The Claude Console wizard wants an issuer URL, and the developer of a board-game rules helper on Amazon EKS does not have one yet. For Workload Identity Federation (WIF) with projected service-account tokens, the pod's Kubernetes token is exchanged for Claude API access, and that token is signed by the cluster's OIDC issuer. Every EKS cluster has a unique one, so finding it is the first configuration step:

```bash
aws eks describe-cluster \
  --name <cluster-name> \
  --query "cluster.identity.oidc.issuer" \
  --output text
```

The command prints something like `https://oidc.eks.us-west-2.amazonaws.com/id/6FA42E7BFDE8549CB...`. That URL is registered with Anthropic as a federation issuer. It must exactly match the token's `iss` claim, and each cluster gets its own issuer registration. The cluster also needs an IAM OIDC provider enabled.